# How to Reuse a Trained resolVI Model on a New Sample

This procedure follows the spatial transcriptomics reference in the scvi-tools skill of the Bio-Research plugin (`anthropics/knowledge-work-plugins`). resolVI is a semi-supervised model in `scvi.external` that learns cell type assignments and spatially aware representations from spatial data. Transferring a trained model to new spatial data is called query mapping. The code uses scanpy as `sc` and squidpy as `sq`, with `model` already trained on a dataset named `adata`.

**1. Inspect what the model learned on the original data.** Store the latent representation, cluster it and plot the clusters in space.

```python
adata.obsm["X_resolVI"] = model.get_latent_representation(adata)
sc.pp.neighbors(adata, use_rep="X_resolVI")
sc.tl.umap(adata)
sc.tl.leiden(adata, resolution=0.5)
sq.pl.spatial_scatter(adata, color="leiden")
```

**2. Read the new Visium sample.** Copy its `X` matrix into a layer named `counts`.

```python
query_adata = sc.read_visium("new_sample/")
query_adata.layers["counts"] = query_adata.X.copy()
```

**3. Prepare the query, then load it.** Both calls name the trained model as `reference_model`. The second call returns a new object, `query_model`.

```python
model.prepare_query_anndata(query_adata, reference_model=model)
query_model = model.load_query_data(query_adata, reference_model=model)
```

**4. Fine-tune on the query.** The example runs up to 20 epochs, compared with the `max_epochs=50` used when the original resolVI model was trained.

```python
query_model.train(max_epochs=20)
```

**5. Predict cell types for the new sample.** Setting `soft=False` returns labels, whereas `soft=True` returns probabilities.

```python
query_labels = query_model.predict(query_adata, num_samples=3, soft=False)
```

Steps 3 through 5 run in a fixed sequence: prepare, load, train and predict. The training and prediction calls are made on `query_model`, while the preparation and loading calls are made on `model`.